To learn whether a non-lawyer is about to receive a final call on how to classify a worker, Claude is told to look up the user's Role first. It reads `## Who's using this` in `~/.claude/plugins/config/claude-for-legal/employment-legal/CLAUDE.md` and checks for the value Non-lawyer before giving any final "Proceed as IC / employee / agency / vendor" recommendation (IC standing for independent contractor). This check is the consequential-action gate of the `worker-classification` skill, which ships in the employment-legal plugin of Anthropic's claude-for-legal repository on GitHub.